**Is Claude Fable 5.1 text marked?**

Yes. From the day it launched, September 1, 2026, text written by Claude Fable 5.1 carried a mark, and so did text from Claude Mythos 5.1. An existing integration needs no edits on the request side and none in the code that processes responses. The mark is known as Anthropic's text watermark.